Gift cards went out twice to one customer of a loyalty rewards app. The card vendor had been slow, the backend gave up and reported an error to the agent, and the agent simply asked for the card again. The vendor ended up filling both requests.

Two habits address this in a Claude Managed Agents session with async tools, which is in beta under the header `managed-agents-2026-04-01`. First, the client sets its own time limit for each call that its code answers, so a stalled vendor doesn't leave a call open indefinitely. Second, the client makes a repeated call safe, because the agent might call the tool again after the client ends a call. For the rewards app, that could mean checking whether this customer's reward was already issued before contacting the vendor a second time.